# Questions and answers: evaluating a remote MCP server with mcp-builder

**Which script runs the evaluation?**
The mcp-builder skill in Anthropic's anthropics/skills GitHub repository provides `scripts/evaluation.py`, a harness that tests how well a Claude model answers questions using an MCP server's tools.

**What arguments does it accept?**
Its single positional argument is `eval_file`, the path to the evaluation XML file. The optional flags are `-h`, `-t`, `-m`, `-c`, `-a`, `-e`, `-u`, `-H` and `-o`.

**Which flags apply to a server reached by URL?**
Two flags belong to the sse and http transports. The `-u` flag (`--url`) takes the MCP server URL, and `-H` (`--header`) takes HTTP headers in `'Key: Value'` format. Capital `-H` differs from lowercase `-h`, which shows the help message.

```bash
python scripts/evaluation.py \
  -t http \
  -u https://example.com/mcp \
  -H "Authorization: Bearer token123" \
  evaluation.xml
```

**Does the script start such a server?**
No. With sse or http, the server must be started separately beforehand, and the script connects to it at the specified URL.

**Where does this command fit in the whole process?**
It is the third of four steps in the skill's workflow. First comes an XML evaluation file made of `<qa_pair>` elements, each holding a question and an answer. Second, dependencies are installed and the API key is exported:

```bash
pip install -r scripts/requirements.txt
export ANTHROPIC_API_KEY=your_api_key
```

Third, `scripts/evaluation.py` is run against the MCP server. Fourth, the resulting report is reviewed.